One default model for helper agents

Dana maintains a data pipeline and lets Claude Code delegate file searches and small checks to helper agents. To keep them on a light model, she has been editing every agent definition one at a time.

The environment variable `CLAUDE_CODE_SUBAGENT_MODEL` sets a shared default instead. It applies to subagents, agent team teammates, and workflow agents that haven't been assigned a model some other way, and it accepts either an alias such as `haiku` or a full model name.

```bash
export CLAUDE_CODE_SUBAGENT_MODEL=haiku
```

It is only a default. A model chosen for a particular invocation takes precedence, and so does a `model` field in an agent's definition, even when that field says `inherit`. The definitions Dana already edited therefore keep their own models. To change that precedence, she sets `CLAUDE_CODE_SUBAGENT_MODEL_FORCE`.